A business with two accounting ledgers connected needs one of them to supply a report's totals, so the owner is asked to name the source of record. Any of five ledgers can serve: Xero, QuickBooks, Zoho Books, NetSuite or MYOB. The figures drawn include revenue, expenses, profit and loss lines, receivables aging, payables, and splits by class and location, although MYOB covers just P&L, receivables and payables and reaches back three financial years. These ledger rules come from report-builder, the recurring-report skill in Anthropic's Small Business plugin.